`mcp-proxy` is the Docker Compose service that runs the tunnel's proxy in the MCP tunnels quickstart for Claude Platform (research preview). Its image comes from Anthropic's public registry and is pinned by sha256 digest. Two read-only mounts supply the proxy configuration and the `data` directory, which holds the TLS certificate and key.

```yaml
mcp-proxy:
  image: us-docker.pkg.dev/anthropic-public-registry/images/mcp-proxy@sha256:d243d30642d39857a0579e465cb3b9bf3ae7c1141e83143bb6856777a31467a5
  volumes:
    - ./config/mcp-proxy.yaml:/etc/mcp-gateway/config.yaml:ro
    - ./data:/data:ro
  restart: unless-stopped
```